**Withdrawing or reading an attestation on a user profile**

To withdraw an attestation from a beta user profile with the Anthropic TypeScript SDK, a developer writes null for that value; any other value is an object. The write needs `platform-efs-attestation-2026-11-05` passed as the beta value, and so does a read. Calls to the eligibility list methods need no such step, since those methods include the beta value automatically. The field holding these values is `policy_attestations`, introduced in release 1.18.0 on 2026-12-07.